**What the Code tab decides itself: worktrees, PR links and the view**

A local session in Claude Desktop's Code tab handles three things without Claude Code's terminal settings. Users select how the transcript looks through **Transcript view** in the session menu, which takes the place of `verbose` and `viewMode`. Links to a pull request point to its own URL, ignoring the template in `prUrlTemplate`. The session's worktree is created without reference to `worktree.baseRef`, `worktree.sparsePaths` or `worktree.symlinkDirectories`. Terminal sessions keep honoring all of these keys, so administrators don't need to delete them.